Mei-Ling, a graduate student making her first open-source contribution, has finished setting up the anthropic-sdk-python development environment with `uv`, the repository's dependency manager. She has written a small file to try out her change and wonders how to run it inside that environment.

CONTRIBUTING.md for the Anthropic SDK for Python gives two ways. She can prefix the command:

```sh
$ uv run python script.py
```

Or she can activate the virtual environment manually, after which the `uv run` prefix can be omitted:

```sh
$ source .venv/bin/activate
$ python script.py
```

Since Mei-Ling plans to rerun her file many times in one terminal session, she activates `.venv` once and types the shorter command from then on.